**Pulling one part out of a Claude summary**

Suppose an application needs only the list of parties from a sublease summary and has no use for the rest. That is possible when Claude has been prompted to give every topic a separate, marked container, because code can then extract the containers one at a time. JSON would work for this, and so would any other format. The Claude Cookbook summarization guide does it with XML tags: its guided sublease summary, produced by the Python function `guided_sublease_summary` with `claude-sonnet-5-5` as the default model, wraps each topic in a tag like `<parties involved>`.